**Checking my understanding: if I put a Zoom Meeting SDK app with a GUI into a Windows container, it's supported but I won't see its window, and the Docker host has to be Windows. Correct?**

Yes on both counts. According to the Windows Meeting SDK reference in the partner-built Zoom plugin (anthropics/knowledge-work-plugins), Windows containers require a Windows-based Docker host. The same reference says GUI applications are supported in these containers but won't display their UI. That note accompanies its template Dockerfile, which is built on the Windows Server Core image `mcr.microsoft.com/windows/servercore:ltsc2022`. So plan for a Windows machine as the host, and don't count on seeing or clicking the app's interface once it is containerized.